**Q: I enabled computer use, but Claude still reaches for connectors most of the time. Is something misconfigured?**

Nothing is wrong. In the Claude desktop app, Claude usually tries a connector (a link to a tool like email or a CRM) first, then the built-in browser panel, and turns to computer use (beta) when neither fits. Computer use means Claude operates your screen, mouse, and keyboard, and clicking through one step at a time is the slowest of the three routes.

It suits installed software that has no connector, like an accounting program, a design tool, or an internal company app. It also fits work that moves between apps, such as taking figures from one program into another.